**GitHub traffic from a tightly restricted device**

An administrator may notice a device running Claude Desktop on third-party (3P) contacting GitHub or a repository's `origin` even though it uses the most restrictive example configuration. This traffic is expected. The app looks up pull request status on GitHub using the `gh` sign-in that belongs to the user, and it performs fetches from `origin`. Both come from Code sessions, which keep these connections under the Locked down security profile.